**I work in research administration and need an overview of what our institution publishes. I assume Claude would have to run a separate OpenAlex lookup for each metric?**

It doesn't need to. The OpenAlex connector for Claude, which draws on the OpenAlex index of scholarly research, can profile an institution's output in one call. That profile covers publication volume by year and by type, the open-access share, the share of output in the top 10% most cited, the strongest fields, and the top collaborating countries and institutions. The same single-call profile is available for a funder or for a topic, so you are not limited to looking at institutions.